**Decision guide: on-demand or threshold compaction?**

The Claude Messages API can summarize a long conversation in two ways. On-demand compaction (beta, header `compact-2026-09-04`) runs when your code sends the `compaction` parameter and yields a signed `compaction` block. Threshold compaction (`compact_20260112`) is configured through `context_management`, the field that also holds context editing.

*Does the application use message threads?* Then on-demand compaction is unavailable. A thread does accept one form of threshold compaction on three platforms: the Claude API, Claude Platform on AWS, and Claude in Microsoft Foundry.

*Do you want both kinds at once?* They don't mix. `compaction` and `context_management` can't be sent on one request, and once a request carries a signed block, `compact_20260112` can't run on it.

*Must the latest exchanges stay exact, or must the chat keep moving?* On-demand compaction has a variant for each need. Compaction that keeps recent turns leaves the last turns word for word. Compaction in the background lets the conversation go on while the summary is written. The two can be combined. If you send thinking blocks back and use either one, the rules for compaction and preserved thinking apply as well.

*Is your model covered?* On the Claude API's Messages API, the on-demand beta supports:

- Claude Fable 5.2, Fable 5.1 and Fable 5
- Claude Mythos 5.2, Mythos 5.1, Mythos 5 and Mythos Preview
- Claude Opus 5.6, Opus 5.5, Opus 5, Opus 4.8, Opus 4.7 and Opus 4.6
- Claude Sonnet 5.6, Sonnet 5.5, Sonnet 5 and Sonnet 4.6
- Claude Haiku 5.5